Plant data can be present, well-formed and still an hour wrong, without any error being raised. Every correlation built on such data carries the mistake forward while appearing perfectly reasonable. That is the danger of a misaligned timestamp, and the onboarding reference file `time-config.md` in the Claude for Manufacturing plugin sums it up with the phrase "a hole that looks like a value."